**Why one change often lands in several places in a Claude SDK**

New behavior on `create` is usually not finished until the streaming, parsing and tool-runner entry points have it as well, because each is a copy of the way to create a message. The same duplication runs between stable and beta: generated types exist twice, and so do the hand-written helpers built on them, so an edit to either side prompts a look at the twin. The shared rules of the Claude SDKs say so in the CLAUDE.md of anthropic-sdk-rust.